# Choosing a replacement for forced tool choice on Claude Fable 5.2

Forced tool choice means `tool_choice` set to `{type: "any"}` or `{type: "tool", name: "..."}`. Claude Fable 5.2 returns a 400 error for both in the Messages API. The right substitute depends on why the tool was forced.

| Your goal | What to send to Claude Fable 5.2 |
|---|---|
| A call to a particular tool with well-formed input | `tool_choice` at `auto`, the tool named in your instruction, and `strict: true` on the tool |
| Schema-valid JSON, with the tool serving only as a wrapper | JSON outputs |
| A call the application requires on this turn | A mid-conversation system message |
| A turn without tool calls | `tool_choice: {"type": "none"}` |

**Strict tool use.** Marking a tool `strict: true` makes the call match its schema. The instruction is what asks for the call.

**Required calls.** Where the platform supports mid-conversation system messages, append one after the most recent `user` turn. It should identify the tool, declare the call required for this turn, and direct Claude to open with it. For example: "A call to `get_inventory` is required for this turn. Open your response with that call." Since earlier turns aren't edited, their thinking blocks and prompt cache hits remain valid.

**Organizations with customer-managed encryption keys.** Structured outputs, which cover strict tool use and JSON outputs, are unavailable there for Claude Fable 5.2 and Claude Mythos 5.2. Keep `auto` and the instruction that names the tool, leave out `strict: true` and `output_config.format`, and validate tool input and output in your own code.